Suppose an investigator on Claude Platform finds a related message ID in the team's own logs and wants to pull it up beside a case from Anthropic. If no Safety Case belonging to the organization lists that message, an access token cannot read it. Tokens with the `flagged_messages:read` scope reach only messages that appear in a Safety Case, so the IDs to request from the beta Safety Cases API are the ones in each case's `transcripts`.